When Terraform should manage Anthropic resources on a cloud platform, the provider block has to say which one. Claude Managed Agents on Amazon Bedrock is selected with `"bedrock"`, Claude Platform on AWS with `"aws"`, and Claude Models on Google Cloud (Anthropic managed) with `"google_cloud"`. Two of these run on AWS, yet their values differ. The chosen string goes in the `platform` argument of the Anthropic Terraform provider's `provider "anthropic"` block.